**Questions and answers: toxic study drugs in the clinical-trial-protocol skill**

The clinical-trial-protocol skill, published in Anthropic's anthropics/healthcare repository, instructs Claude on drafting preliminary trial protocols, which are not medical or regulatory advice.

*How does a draft protect the people handling the drug?*
Section 6.3 includes cytotoxic precautions where applicable: NIOSH guidelines, closed-system transfer devices, double gloves and a gown. Biohazards such as bloodborne pathogens and infectious material are addressed, as are staff training requirements.

*What about spills?*
The draft covers spill kit availability, cleanup procedures and reporting.

*Where is the drug prepared, and how is it checked?*
The preparation area is named, such as a biological safety cabinet or sterile compounding area, together with special handling and personal protective equipment (PPE). A visual inspection has rejection criteria, for example discoloration or particulates, and required label elements are listed.

*Which mixing details are needed?*
For a product that is reconstituted, they are the diluent's type and volume, mixing instructions, final concentration and stability afterward. For one that is diluted, they are final volume, incompatibilities and compatible diluents such as D5W or 0.9% NaCl.

*How is the participant's toxicity managed?*
When dose modifications are required, Section 6.2 groups supportive care by toxicity. Transfusion thresholds and indications for the growth factor G-CSF fall under hematologic. Antidiarrheals, antiemetics and nutritional support fall under gastrointestinal. Corticosteroid protocols and additional immunosuppression cover immune-related toxicity in immunotherapy, and organ-specific toxicities get targeted strategies.

*Can the drug be tried again?*
Section 6.2 states the re-challenge criteria after toxicity resolves and when re-challenge is contraindicated.